The prop-inventory assistant of a touring theater company presents a valid identity token whose claims fit its trust entry, and still the swap for Claude API access fails.

With Workload Identity Federation, every federated token is scoped to one workspace, and two workspace conditions can break the exchange:

1. **The workspace is not specified.** When the federation rule is enabled for all workspaces or for more than one, the exchange request must set `workspace_id` to one of them, or it fails.
2. **Membership is missing.** The exchange fails if the service account (the non-human identity the token acts as) is not a member of the token's workspace.

The developer checks which workspaces the rule covers. With several, the request needs `workspace_id`. With just one, the token is scoped to that workspace. In both cases the service account must be a member there.